A community radio station generates on-air announcements with Claude. Each request holds a long station style guide, followed by a block with the current time and the next three songs. The developer marked the final block for reuse, reasoning that everything before it would be covered. Every call now writes tokens and none reads them.

In Claude prompt caching, the write occurs only at the breakpoint, which is the block carrying `cache_control`. When that block changes per request, as timestamps, per-request context and the incoming message do, the prefix hash never matches.

The marker belongs on the last block that stays identical across requests, here the end of the style guide:

```json
"cache_control": {
  "type": "ephemeral"
}
```

The time and song list then follow the breakpoint as the varying suffix.